An operations lead at a commercial landlord, Samuel, looks at a published 66% pass rate for lease summaries and worries that this is the ceiling for his own project. That number comes from the Claude Cookbook guide "Summarization with Claude" (August 7, 2024), where the older Claude 3.5 Sonnet earned it in a recorded run of Promptfoo, an open source LLM evaluation toolkit. The test documents were entirely notional: some were generated by Claude, and others were taken from the SEC government website. The guide calls the result just the beginning and expects much better performance with real data, because a team working with its own documents knows more about the distinct problem set it is solving. For Samuel, that points to evaluating on his company's actual leases.